**Does a session remember that I asked for previews?**

*My first stream on a Claude Managed Agents session used `event_deltas[]` and showed text as it was generated. Later code reopens the stream with the plain URL. Will the setting carry over?*

It won't. In the Managed Agents beta, opting in to previews is a property of one stream connection, and the session doesn't hold it. The reopened connection receives buffered events such as `agent.message`, the complete reply emitted after its model request finishes. It never receives the preview events `event_start` or `event_delta`.

Pass the parameter every time you open a stream that should preview. The brackets can be percent-encoded:

```
GET /v1/sessions/{session_id}/events/stream?event_deltas%5B%5D=agent.message
```

A connection without previews still gets a complete, correct stream.